**Get Project Tags (Claude API, beta)**

Get Project Tags is a beta endpoint in the Claude API, listed among the organization endpoints for apps and projects. It retrieves a project's tags. The call uses the HTTP `GET` method, and the project is identified in the path by the `{claude_project_id}` placeholder:

```
GET /v1/organizations/apps/projects/{claude_project_id}/tags
```

Setting or removing tags is the job of a separate endpoint, Update Project Tags, which sends a `POST` to this same path.